Deleting a skill version on Claude Models on Google Cloud (Anthropic managed) looks like a job for `skills.delete`, but that IAM permission covers only `DELETE /v1/skills/{skill_id}`. Likewise, `skills.create` covers `POST /v1/skills` and not the creation of a version. All three skill-changing permissions sit only in `roles/claude.user` and `roles/claude.admin` among the predefined roles. For `POST /v1/skills/{skill_id}/versions` and `DELETE /v1/skills/{skill_id}/versions/{version}`, the one required is `skills.update`.